**On claude.ai, can an Agent Skill grab code from GitHub or npm?**

Yes. When a Skill runs on claude.ai, its code execution environment (the place where the Skill's scripts run) can install packages from npm and from PyPI, and it can pull from GitHub repositories.

Treat those abilities as belonging to claude.ai, because the limits differ by platform. The Claude API gives a Skill no network access and no runtime package installation, so a Skill that pulls a repository or installs an npm package as it runs can't do so through the API. If you want one Skill to serve both platforms, list its required packages in `SKILL.md` and verify their availability in the code execution tool documentation.